A print shop's ordering tool uploads draft proofs so that Claude can check them for typos. Each upload gets a one-day lifetime, and the developer is about to note in the team wiki that drafts are certain to be erased after 24 hours.

That note would overstate what Claude Platform's Files API offers. The `expires_in_seconds` parameter of `client.files.upload` sets when a file expires, and a message that references an expired file fails. Expiry is not a guaranteed-deletion control, though, and should not be assumed to guarantee deletion. Anyone relying on it for data handling should first read Anthropic's File expiration guidance for the Files API.

The wiki can accurately say that drafts expire after 86,400 seconds. Deleting is a separate operation in the TypeScript SDK (0.119.0 or later, no beta header):

```typescript
await client.files.delete(uploaded.id);
```